A catering company's menu-costing tool has been staff-only since day one and has never been through Anthropic's review. Partner kitchens now want in, but the developer can't find a choice for letting everyone log in.

For an organization-only OAuth app using Sign in with Claude (in beta), the option available under **Who can link** on the **Settings** tab in the Claude Console depends on approval. **Any Claude user** is available if Anthropic has approved the app, and it requires the homepage to be on a proven domain. **Test users only** is available if Anthropic hasn't, which is the caterer's case.

The developer adds up to 10 members under **Test users** before saving, because other members can lose access until approval. After saving **Test users only**, the developer publishes the app with **Submit for review**.